**Can a script find out when our Claude API keys expire, or do I have to look by hand?**

Both routes work. For a script, use the Admin API, which is the API for managing an organization. It reports each key's `expires_at` on List API Keys and on Retrieve API Key, so a scheduled job can flag the keys that are due for rotation.

For a manual check, open the API keys table in the Claude Console, which shows each key's expiration.

Rotate a Developer API key before its date arrives. After expiry, requests made with the key return a 401 `authentication_error`, and the key can't be turned back on.